**Which kinds of apps does the same-device rule cover in Sign in with Claude?**

*A reviewer flagged our design with "must finish on the same device." We ship a terminal tool and a desktop client. What's the rule, and what breaks if we ignore it?*

It covers any app that waits for the result of the sign-in. Desktop, mobile, and CLI apps are the typical cases, so both of yours are included if they wait for the outcome. For such an app, complete the sign-in on the device that runs the app: the user who starts it from your terminal tool on a workstation finishes it on that workstation.

The consequence of ignoring the rule is a security hole, since someone else can be signed in as your user. Sign in with Claude is currently in beta.